A conversation already in progress holds the old MCP connector server name in its history, so a rename for Claude Sonnet 5.6 reaches beyond `mcp_servers` and `tools`. Every `mcp_tool_use` block you replay needs the new `server_name` (`serverName` in Java and PHP, `ServerName` in C# and Go). Because this counts as editing earlier turns, have the API drop the thinking blocks that fail, for the rest of that conversation, at a possible cost of more output tokens. The control needs the beta header `thinking-binding-controls-2026-08-01`:

```json
{
  "model": "claude-sonnet-5-6",
  "max_tokens": 16000,
  "thinking": {
    "type": "adaptive",
    "block_binding": { "prefix_mismatch_behavior": "drop_block" }
  },
  "messages": [{ "role": "user", "content": "..." }]
}
```